Looking for savings, a technical director named Ingrid proposes dropping review during translation. One agent per file would be cheaper, she reasons, and the compiler comes afterward anyway.

The Claude Code Migration Kit argues against that cut in `prompts/04-translation-kickoff.md`, which calls four agents per file "the multiplier and the product". Its per-file pass has adversarial reviewers assume that each translation is wrong, with fix agents applying confirmed findings.

The kit offers two pieces of evidence from its own runs. First, it says Run 1's catches came from adversarial review at the map, inventory and bakeoff stages. Second, it says the one run that skipped the per-file pass hit, in the compile step, the exact failure class that the pass exists to catch. The prompt cites RUN-NOTES, Run 1 deviations. By the kit's account, Ingrid's plan repeats the shortcut that run took.